**Q: What can the Claude mobile app do with my phone's own apps? Can it read an old text thread and turn it into a note?**

On iOS or Android, Claude can connect with your device's system apps so you can act from within a chat. It can draft messages, emails or calendar events, and it can find locations.

Your second question is a different job. The mobile app drafts new messages from your phone, but reading an existing Messages thread and writing the Apple Note happens through the Claude desktop app's extensions on a Mac: "Read and Send iMessages" and "Read and Write Apple Notes". So use the phone to draft something new, and use Claude for Desktop on the Mac to turn a past conversation into a note.